**`AnthropicSelfHostedEnvironmentAccess`: where did this policy come from?**

It is a managed policy for Claude Platform on AWS, the offering that gives access to the Claude API with AWS billing and IAM authentication. It was introduced on May 29, 2026, together with new IAM actions. Both arrived on the day that three Claude Managed Agents features became available on that platform:

- webhooks,
- multiagent orchestration,
- self-hosted sandboxes, an alternative to running tool execution in Anthropic's infrastructure.

If your IAM setup for Claude Platform on AWS was written before May 29, 2026, it predates both the policy and those new actions.